`fallbacks` and `computer_20250124` each cause an HTTP 400 on Claude Haiku 5.5. A `fallbacks` list is rejected because this model has no server-side fallback. A `tools` entry of type `computer_20250124`, a computer tool type, is rejected on the Claude API and on Google Cloud, where the type to send is `computer_toolset_20260801`.

The replacement tool declaration for Claude Haiku 5.5:

```json
{"tools": [{"type": "computer_toolset_20260801"}]}
```